**Q: What should an MCP server send back when a client calls a tool name that doesn't exist?**

A standard JSON-RPC error. The Model Context Protocol (MCP) specification 2026-07-28 classifies an unknown tool as a protocol error, which indicates an issue with the request structure itself that models are less likely to be able to fix. The response carries an `error` object:

```json
{
  "jsonrpc": "2.0",
  "id": 3,
  "error": {
    "code": -32602,
    "message": "Unknown tool: invalid_tool_name"
  }
}
```

Two other situations fall in the same category: malformed requests that fail to satisfy the CallToolRequest schema, and server errors. MCP's second mechanism, a tool result with `isError: true`, is used for tool execution errors such as API failures, input validation errors and business logic errors.